**Two approvers everywhere, security sign-off on review rules**

An organization that wants a two-person default in all repositories except `sandbox` can write this Claude Approvals rule:

```yaml
    paths: ["org:**", "!org:sandbox/**"]
    verdict: { claude: comments, seats: 2 }
```

To make edits to review rules need a non-author from a security team, it adds a second rule:

```yaml
    paths: ["org:**/.claude/**", "org:**/REVIEW.md", "!org:sandbox/**"]
    nested: inherit
    verdict: { claude: comments, seats: [{ count: 1, from: [acme/security, "!pr/authors"] }] }
```

With `inherit`, a pull request has to meet this rule alongside a repository's own. Both rules go in `.claude/approvals.yml` in `claude-config`, the organization policy.